Growers at a commercial greenhouse text pest sightings to a Go service, which currently hunts for crop names with regular expressions and misses many of them. Structured outputs on the Claude API replace that workaround by making Claude's response follow a JSON schema that travels with the request. The Claude Go SDK takes a raw schema as a `map[string]any`. It goes in the `Schema` field of `anthropic.JSONOutputFormatParam`, which is the `Format` of `anthropic.OutputConfigParam`, and `client.Messages.New` sends it.

```go
client := anthropic.NewClient()

message, _ := client.Messages.New(context.TODO(), anthropic.MessageNewParams{
	Model:     anthropic.ModelClaudeOpus5_6,
	MaxTokens: 1024,
	Messages: []anthropic.MessageParam{
		anthropic.NewUserMessage(anthropic.NewTextBlock(
			"Extract the sighting: aphids on the basil again.",
		)),
	},
	OutputConfig: anthropic.OutputConfigParam{
		Format: anthropic.JSONOutputFormatParam{
			Schema: map[string]any{
				"type": "object",
				"properties": map[string]any{
					"crop": map[string]string{"type": "string"},
					"pest": map[string]string{"type": "string"},
				},
				"required":             []string{"crop", "pest"},
				"additionalProperties": false,
			},
		},
	},
})
```

Each object in the map needs `"additionalProperties": false`, and unsupported schema features cause a 400 error.